To review flagged messages, an online-course company wants one internal dashboard covering its tutoring, grading, and support workspaces. The developer tries to script the sign-in rule with his admin automation and cannot create it.

The dashboard needs a Workload Identity Federation rule with the `flagged_messages:read` OAuth scope. A federation rule exchanges an identity provider's JWT for an Anthropic token, and this scope opens the Safety Cases API endpoint that reads a flagged message from any workspace in the organization. One rule serves all three workspaces.

Three requirements apply to such a rule. Its service account needs the `admin` organization role. An organization admin must create it in the Claude Console, and an `org:admin` access token is limited to creating rules scoped to `workspace:developer` or `workspace:inference`. Afterward, only an organization admin can edit the rule or change its issuer's signing keys.